**Q: I've done plenty of Zoom meeting integrations, but this project is about calls and a virtual agent. Does Claude's Zoom plugin cover those, or only video?**

It covers them. The choose-zoom-approach skill, in the partner-built Zoom plugin from Anthropic's knowledge-work-plugins GitHub repository, has a decision table that pairs each problem type with a primary Zoom surface, meaning the main integration option to build on. Two rows apply to your project.

Phone workflows go to the Phone surface. Contact Center or Virtual Agent flows go to the Contact Center or Virtual Agent surface. These rows are separate from the meeting and video entries, where the skill names the Meeting SDK and the Video SDK.